**Moving Claude OpenTelemetry tracing from prototype to production. What export setup is recommended?**

Send the Claude SDK's spans through an OpenTelemetry Collector, the vendor-neutral proxy that batches, retries, redacts and fans out spans, so application code never holds vendor credentials. Use `BatchSpanProcessor` rather than `SimpleSpanProcessor`, and call `provider.shutdown()` on exit to flush the last batch.

Leave the SDK's `content_mode` on `metadata_only` until your data policy says otherwise. For the Claude API's server-side spans, register one Console telemetry destination per backend; organization admins add them under Settings > Telemetry destinations, up to 10. A destination has its own content mode (Metadata only or Full content), independent of the SDK's, so set each deliberately. SDK and API spans are both in beta.